**Design note: capacity planning for a launch on Claude Models on Google Cloud (Anthropic managed)**

This note covers a document-summarization service moving from the first-party Claude API to Claude Models on Google Cloud (Anthropic managed), where Anthropic runs the Claude API and we reach it through our Google Cloud project.

**Prompt sizes.** Our chunking logic stays as it is. Each model's context window has the same size here as on the Claude API.

**Current limits.** Anthropic manages rate limits for this offering. We read ours at `platform.claude.com/spending/rate-limits` in the Claude Console, and our dashboard will fetch them with the Rate Limits API. The page's **Custom tier** badge appears for every organization on the offering regardless of usage tier, so it isn't a planning input.

**Rollout pace.** Ramp limits also apply. They cap how quickly our Anthropic organization's token usage on a model can climb, so we plan to shift traffic over in stages.

**Asking for more.** If we need headroom, we will click **Request higher limits** on the **Rate limits** page, complete all the fields (models, peak tokens per minute, use case and reason, expected monthly spend in whole US dollars, one contact email), and click **Send request**. Rough estimates suffice.

**Numbers for the form.** Our estimated busiest minute has 900,000 input tokens, of which 600,000 are read from the cache, and 80,000 output tokens. We enter 300,000 for **Input** and 80,000 for **Output**. Cache reads are omitted because most models don't count them toward input-token limits, and the form wants peaks in place of daily totals. These values cover each model we select; an exception for one model goes in the use-case field.